**Is there a way to work with my CRM from inside Claude without opening the CRM itself?**

Yes, Windsor.ai for CRM is a plugin listed in the Claude marketplace for this purpose. It lets you report on and update your CRM (customer relationship management system) from Claude, with the connection running through Windsor.ai. Six CRMs are covered: HubSpot, Salesforce, Pipedrive, GoHighLevel, Zoho CRM and ActiveCampaign. Reporting spans all six. The plugin's crm-manage skill, which makes confirmed changes, names four of them: HubSpot, Salesforce, Pipedrive and GoHighLevel.